**Q: In our Java service, computer use calls go through the beta client with `.addBeta()`. Does that stay when we move to `computer_toolset_20260801`?**

Take it out. The toolset is sent without a computer use beta header, so stop sending `anthropic-beta: computer-use-2025-11-24` or `anthropic-beta: computer-use-2025-01-24`, whichever your earlier tool version needed.

In the Java SDK, that means removing the `.addBeta()` call and sending Messages API requests through the standard client, not the beta namespace. The equivalent in other SDK languages is `Betas` in C# and Go, `.add_beta()` in Rust, and `betas` elsewhere. Those headers belong to the earlier beta versions, `computer_20251124` and `computer_20250124`, which require them on every request.